**A recorded strip and `drop_block` cost the same reasoning**

A recorded strip is app code that deterministically removes `thinking` blocks from the turns a compaction scheme retains, and notes that it did so. `drop_block` is a value of one Claude API request field that makes the preserved-thinking check discard reasoning after the edit point instead of failing the request. For a compaction scheme that breaks the check on a model such as Claude Fable 5.2, the two are equivalent in effect, since the same reasoning is lost either way. They differ in form: the strip is explicit, and `drop_block` is a single field.